# How to build a plugin by talking to Claude

These steps use Create with Claude, which makes a plugin (a bundle of skills, commands, and connectors) through a conversation in claude.ai or the Claude desktop app.

1. **Find the Add menu.** In claude.ai, open the your plugins page at claude.ai/customize/plugins/yours. In the desktop app, select **Customize** in the sidebar and then **Plugins**. If the sidebar shows **Plugins** instead, select that directly. Then select **Add**.

2. **Choose Create with Claude.** A new conversation opens, or a new Cowork task in the desktop app. A request to create a plugin is already filled in, ready for you to send. This route is meant for people who can explain the task but would rather not write skill files.

3. **Explain the job.** Use the words you would use with a colleague. Cover three things: what the task is, when it comes up, and what a good result looks like.

4. **Reply to Claude's follow-up questions.** One such question is which of your connectors the plugin should use. Your answers aren't permanent, since you can change any of them later.

5. **Save the result.** Claude writes the skills and commands, adds the connectors you picked, and assembles everything as a `.plugin` file. The file appears as a file card in the conversation. Select **Save plugin** on the card to add it to your account.

After the save, the plugin is listed on the your plugins page.